**The `input` attribute of a tool use block (Claude API, Python)**

The `input` attribute of a tool use block holds the parameters that Claude wants passed to a tool function. A tool use block is the part of Claude's response that requests a tool call. In Python, the developer reads `input` from the block and calls the function with it:

```python
tool_use_block = response.content[1]
input_params = tool_use_block.input
result = get_current_datetime(**input_params)
```

Here `input_params` is a dictionary, and the double asterisk (`**`) unpacks it into the keyword arguments that `get_current_datetime` expects.